A corporate secretary already has a board-approved table of who may approve what, and she would hate to retype it into a questionnaire. Part 1 of the cold-start interview, the setup skill of the corporate-legal plugin in Anthropic's anthropics/claude-for-legal repository, lets her hand it over. This company profile step takes 2 minutes and always runs, whichever practice-area modules are active. It begins by asking for a delegation-of-authority policy, a board-approved authority matrix or a prior corporate-governance memo. She can paste the contents, share a file path, or say 'no' and take the questions one at a time. If she shares a document, the skill tells Claude to read it, extract company identity, legal-team size and escalation/authority structure, confirm what it found, and skip the corresponding detailed questions.